**Loading only selected skill subdirectories**

Claude Code can load a chosen set of skill subdirectories for a plugin and skip the scan of its default `skills/` directory. This happens when the plugin's marketplace entry has the marketplace root as its `source` and names specific subdirectories. Declaring paths in the plugin's `plugin.json` manifest does not narrow anything, because there they are added on top of the default directory. In both places the key has the same name, `skills`.